`block.AsAny().(type)` is the type switch that the Anthropic Go SDK uses to tell apart the blocks in `response.Content`. For a Claude API request that includes a code execution tool, the loop needs three cases: `anthropic.ServerToolUseBlock` for the server tool call, and `anthropic.BashCodeExecutionToolResultBlock` and `anthropic.CodeExecutionToolResultBlock` for the two forms that a result can take.

```go
for _, block := range response.Content {
    switch b := block.AsAny().(type) {
    case anthropic.ServerToolUseBlock:
        fmt.Println("tool:", b.Name)
    case anthropic.BashCodeExecutionToolResultBlock:
        fmt.Println("bash result:", b.Content.Type)
    case anthropic.CodeExecutionToolResultBlock:
        fmt.Println("code result:", b.Content.Type)
    }
}
```